The fallback model is the second model in server-side fallback, the one that takes over a refused request inside the same Claude API call. The feature is in beta under the header `server-side-fallback-2026-07-01`. When the handover happens partway through a stream, the fallback model picks up from the text that has already streamed. That earlier text remains on screen, and the client removes nothing at the handover. One case differs: a stream whose stop reason is `refusal` had no answering model, and its text should be discarded.